Which model should a video-editing copilot use if its set of tools grows and shrinks as the user moves from trimming to color work to export? The developer wants those swaps to happen without rebuilding the Claude API prompt cache, and the shortlist includes Claude Sonnet 5 and Claude Sonnet 5.5.

The relevant feature is the pair of `tool_addition` / `tool_removal` blocks, which change tools mid-conversation in place of editing the top-level tool definitions. They need beta header `mid-conversation-tool-changes-2026-07-01` or `inline-tools-2026-09-15`, and they are available on:

- Claude Opus 4.8, Opus 5, Opus 5.5 and Opus 5.6
- Claude Fable 5, Fable 5.1 and Fable 5.2
- Claude Mythos 5, Mythos 5.1 and Mythos 5.2
- Claude Sonnet 5.5 and Sonnet 5.6
- Claude Haiku 5.5

Claude Sonnet 5 does not support them, so Sonnet 5.5 is the shortlisted model that fits.